Whether a call is audited without any configuration depends on its route in Claude Models on Google Cloud (Anthropic managed). Requests to encryption key routes are logged from the start, and so are requests to certain other organization-level routes absent from the IAM permissions page. Both groups fall under Admin Activity logs, the always-on type in Cloud Audit Logs. A route that isn't Admin Activity belongs to the second type, Data Access logs, which record nothing until you turn them on.